Session creation is the point where a developer decides whether a Claude Managed Agents agent may keep talking while its tool calls run. The choice covers a single session, so each new session that should behave this way needs the setting in its own creation request. The beta feature is called async tools, and it is switched on by giving `async_tools` this value:

```json
{"type": "enabled"}
```